**Q: I'm loading Zoom's Component View with script tags and skipping npm. I assume the one `zoom-meeting-embedded` file is all the page needs?**

The CDN setup for Zoom Meeting SDK Web Component View includes more than that file. As shown in the Component View skill of the partner-built Zoom plugin for Claude, five vendor scripts come first, from `https://source.zoom.us/{VERSION}/lib/vendor/`, and the embedded meeting script follows them:

```html
<script src="https://source.zoom.us/{VERSION}/lib/vendor/react.min.js"></script>
<script src="https://source.zoom.us/{VERSION}/lib/vendor/react-dom.min.js"></script>
<script src="https://source.zoom.us/{VERSION}/lib/vendor/redux.min.js"></script>
<script src="https://source.zoom.us/{VERSION}/lib/vendor/redux-thunk.min.js"></script>
<script src="https://source.zoom.us/{VERSION}/lib/vendor/lodash.min.js"></script>
<script src="https://source.zoom.us/zoom-meeting-embedded-{VERSION}.min.js"></script>
```

The vendor files are React, React DOM, Redux, Redux Thunk and Lodash. `{VERSION}` is a placeholder that appears in all six URLs.